Plans that ran one way on a laptop and another way in CI had the developers of a podcast show-notes generator comparing machines for an afternoon. Each machine had run `terraform init` on a different day, and `.terraform.lock.hcl` was not in the repository, so nothing tied them to one release of the Anthropic Terraform provider (`anthropics/anthropic`).

Running `terraform init` picks the newest provider release and writes that choice into `.terraform.lock.hcl`, Terraform's lock file. Committing the file pins the release: the laptops and the CI runner all use the recorded release from then on. The pin lasts until someone deliberately moves it:

```bash
terraform init -upgrade
```

The show-notes team added the lock file to version control and now runs that upgrade command only when it wants a different provider release.